**When to change `limits.max_model_request_bytes`**

`limits.max_model_request_bytes` (`CMA_LIMITS__MAX_MODEL_REQUEST_BYTES`) should be raised only for a model gateway that accepts larger calls, and any non-default value should be at least 1 MiB. On a self-hosted Claude Managed Agents server, it bounds the bytes of messages in one model call, at `67108864` (64 MiB) by default. Messages over the limit make the server drop images and PDFs and then summarize. If they still don't fit, the session ends permanently.